**`input_json_delta` arrives whole for browser members**

`input_json_delta` carries a member call's `input` when a response using the Claude API's browser use tool (`browser_toolset_20260801`) is streamed. For these members, which are browser operations such as `left_click` or `type`, the full input comes in a single complete delta and is not split into fragments. A turn can contain several calls that form a batch, so your application should let the turn finish streaming and only then run the calls in order.